To learn how to set up for development, which code quality standards apply, how pull requests should be prepared and what testing is required, a code contributor to the Claude Cookbooks repository needs one file. The Issue & Contribution Guidelines of anthropics/claude-cookbooks direct such contributors to CONTRIBUTING.md for all four of those topics.